To keep managed-agent sessions on your own machines, with one disposable container for each session, two `ant` CLI commands divide the job. A host process claims sessions from a self-hosted environment using `ant beta:worker poll`. The script passed as `--on-work` then starts a short-lived Docker container for every claim, and inside it `ant beta:worker run` is the entrypoint. Anthropic ships this arrangement as the Docker demo ("one container per session") in the claude-quickstarts GitHub repository, under `managed-agents/self-hosted-sandboxes/docker`.